**Calling List Memory Versions with curl**

List Memory Versions, the beta Claude API endpoint that lists a memory store's version history, can be called from a shell with three headers: `anthropic-version: 2026-10-21`, `anthropic-beta: agent-memory-2026-07-22` and an `Authorization` header carrying the API key as a bearer token. An `anthropic-workspace-id` header is accepted too and is optional.

```bash
curl https://api.anthropic.com/v1/memory_stores/$MEMORY_STORE_ID/memory_versions \
    -H 'anthropic-version: 2026-10-21' \
    -H 'anthropic-beta: agent-memory-2026-07-22' \
    -H "Authorization: Bearer $ANTHROPIC_API_KEY"
```